**Where did the client ID go? I decoded my workload's Entra token to write a Claude API federation rule and there's no `azp` at all.**

Check the token's `ver` claim. If it reads `1.0`, the calling identity's client ID is in `appid`. Microsoft Entra never places `azp` and `appid` in the same token, and v1.0 tokens use `appid`.

This matters for Anthropic's Workload Identity Federation, where a federation rule decides which tokens may be exchanged for an Anthropic access token. A rule that matches on a claim the token does not carry never passes, so a rule containing `azp` rejects every v1.0 token. Match on `appid` instead, or on `oid`, the managed identity's object ID, whose value is the same in both token versions.